**My lead estimated our Inference hooks server as "one endpoint that says yes or no." I've done webhooks before and suspect there's more. What should I scope?**

Plan for four areas when building the AI security server that a Claude Enterprise organization uses for Inference hooks.

The request and verdict schemas define what arrives and what you return: an HTTPS `POST` carrying the conversation transcript, answered with `allow` or `deny`, with a `deny_reason` field whose text the blocked user sees. Signature verification confirms that Anthropic sent the request; requests are signed per the Standard Webhooks specification once your organization generates its signing secret. Operational semantics matter because Anthropic waits for your answer, within a verdict timeout of 5 seconds by default. Integration patterns round out the scope.

Leave out rewriting or redacting prompts, which isn't supported.